**Do plugins that Claude builds for you have their own submission track for the directory? Or do I have to rebuild mine from scratch?**

Neither. A plugin made through **Create with Claude** (the **Add** menu option in claude.ai and the Claude desktop app where Claude assembles skills, commands, and connectors from your description) goes through the normal plugin submission route for Anthropic's directory.

The files you need come from the conversation in which Claude made the plugin. Go back to that same conversation, have Claude give you the plugin as a folder, and submit from there. This detour is needed because the directory reads plugins from a GitHub repository, while the copy you saved lives only on your account.